Twenty minutes after uploading her findings, the safety lead at a restaurant reservations assistant receives word that Anthropic has no valid answer on record. She asks the developer whether the upload failed.

It may be fine. In Enterprise Frontier Safeguards (beta) on Claude Platform, this is a Safety Notice whose `kind.type` is `response_requested`. It refers to the Safety Case (a request to investigate messages) listed in `case_ids`, and its text can read:

```json
"message": "Anthropic has found no valid response to the Case in case_ids. Review the Case and write your response file before the time in respond_by. If you wrote a valid response file in the last hour, ignore this notice."
```

With this wording, a valid file from twenty minutes ago means she can disregard the notice. Anthropic doesn't flag invalid files, so the developer should confirm validity. If the file fails, a corrected one is due before `respond_by`.